**Q: Which part of the Earnings Reviewer managed agent gets market-data access, and what else is it allowed to do?**

That is the `model-updater`/Orchestrator tier, the middle one of three isolation tiers in the Earnings Reviewer template in Anthropic's `anthropics/financial-services` repository. It has connectors to FactSet and Daloopa, both read-only, and it is the only tier with any connectors. Its tools are `Read`, `Grep`, `Glob` and `Agent`; `Write` and `Edit` are absent from that list. This tier does not touch untrusted documents. The template classes earnings transcripts and press releases as untrusted and leaves them to a separate worker, `transcript-reader`, while the tools for writing files sit with `note-writer`.